At a hotel, staff rotate between front desks, and the systems administrator wants to automate attaching someone to a phone when they arrive and detaching them when they move on. Zoom Phone has two endpoints for this job, Assign an entity to a device and Unassign an entity from the device.

The Zoom plugin in Anthropic's knowledge-work-plugins repository lists their granular OAuth scopes, the permission strings an app requests per endpoint. Both use the resource name `device_extension` rather than `device`. Assigning is a write action, `phone:write:device_extension`, and unassigning is a delete action, `phone:delete:device_extension`. Each carries an `:admin` or `:master` suffix. A tool that does both at the admin level would request this pair:

```
phone:write:device_extension:admin
phone:delete:device_extension:admin
```